Fetching a page of local sessions from a terminal takes three ingredients: the URL ending in `/v1/compliance/apps/sessions/local`, a version header, and a bearer credential. With a compliance API key stored in the shell variable `ANTHROPIC_COMPLIANCE_API_KEY`, they combine like this:

```bash
curl https://api.anthropic.com/v1/compliance/apps/sessions/local -H 'anthropic-version: 2026-10-21' -H "Authorization: Bearer $ANTHROPIC_COMPLIANCE_API_KEY"
```

Double quotes surround the `Authorization` header so that the shell substitutes the key, while the fixed version header sits in single quotes. This is the curl form of List local sessions, the Claude Compliance API's GET endpoint for these records.